**I heard Bun got rewritten in Rust with help from Claude. Was that covered at Anthropic's Tokyo event, and who talked about it?**

Yes. Code w/ Claude 2026 Tokyo had a session on rewriting Bun in Rust, and its speaker was Jarred Sumner, the creator of Bun. Sumner walked through two things: why his team rewrote Bun to Rust, and how they carried the rewrite out. The tool named for that work was Claude Code, specifically its dynamic workflows. Keynotes, demos and conversations from Code w/ Claude 2026 Tokyo were recorded and made available to replay.